MCP servers, which are external tool integrations for Claude Code, have five triggers in the decision framework of the claude-automation-recommender skill from the claude-code-setup plugin (anthropics/claude-plugins-official). The skill recommends them when external service integration is needed, such as databases and APIs; for documentation lookup for libraries and SDKs; for browser automation or testing; for team tool integration with GitHub, Linear or Slack; and for cloud infrastructure management.